**Does a successful Messages API response prove that EFS applied?**

*We set up a workspace with Enterprise Frontier Safeguards for our customers, and our test messages come back fine. I assume the API would reject anything that wasn't covered, so we're done, right?*

That assumption is unsafe. A Messages API request goes through the workspace that its credential acts on, and a request that goes through the wrong workspace can succeed without Enterprise Frontier Safeguards (EFS). Your successful tests are therefore no confirmation that EFS applied to them.

Check which workspace the credential acts on. With CLI sign-in, `ant auth status` confirms it. A Developer API key for one workspace uses the workspace set by the key's scope. With a credential for more than one workspace, the `anthropic-workspace-id` header makes the choice.